**Limits on `env` in a project's `.claude/settings.json`**

The `env` block of a project-level `.claude/settings.json` lost the ability to set several variables in Claude Code 2.1.251 (August 28, 2026). The affected names were `CLAUDE_CONFIG_DIR`, `CLAUDE_CODE_TMPDIR`, and the temporary-directory variables `TMPDIR`, `TMP` and `TEMP`. Three places remained for them: your shell, user settings, and managed settings. A shell example:

```bash
export CLAUDE_CODE_TMPDIR=/path/to/tmp
```